An export button in a Ruby screenwriting assistant writes one CSV row per beta message, with two columns that were usually blank. Pressing it after the SDK upgrade crashes on the writer's very first turn.

Those columns read `clear_at` and `output_config`. In Ruby SDK v2, for Claude API version `2026-10-21`, `Anthropic::Beta::BetaMessageParam` is a union of one class per role, and only `BetaSystemMessageParam` has the two attributes. Calling either on a user or assistant message used to return `nil` and now raises `NoMethodError`. The exporter should read them from system messages alone and leave the cells empty for other roles:

```ruby
system_messages = messages.grep(Anthropic::Beta::BetaSystemMessageParam)
system_messages.map(&:clear_at)
system_messages.map(&:output_config)
```